Authentication on Claude Platform comes in several methods that a developer can compare: CLI sign-in, Workload Identity Federation, App Attest and API keys. CLI sign-in uses Anthropic's `ant` command-line tool and opens a browser:

```bash
ant auth login
```

An API key is set in the `ANTHROPIC_API_KEY` environment variable, which Anthropic's SDKs and the `ant` CLI read automatically. The Authentication guide compares all four methods.